`LAST_ID` in the commands below stands for the `last_id` value from a first call to the Compliance API Activity Feed. Sent back unchanged as `after_id`, it fetches the next, older page from Anthropic's endpoint.

```bash
curl --fail-with-body -sS \
  "https://api.anthropic.com/v1/compliance/activities?limit=2" \
  -H "x-api-key: $ANTHROPIC_COMPLIANCE_ACCESS_KEY" \
  -H "anthropic-version: 2026-10-21"

curl --fail-with-body -sS -G \
  "https://api.anthropic.com/v1/compliance/activities" \
  -H "x-api-key: $ANTHROPIC_COMPLIANCE_ACCESS_KEY" \
  -H "anthropic-version: 2026-10-21" \
  --data-urlencode "limit=2" \
  --data-urlencode "after_id=$LAST_ID"
```

Passing `first_id` as `before_id` returns to the previous page. A single request may set `after_id` or `before_id`, never both.